**Self-test: effort and concision on Claude Sonnet 5**

**Questions**

1. A Claude API request to Claude Sonnet 5 sets no effort level. Which one applies, and what are the alternatives?
2. A moderately complex task must stay at `low` effort for latency. What is the risk, and what helps?
3. A cost-sensitive service runs Claude Sonnet 4.6 at `high`. Which Claude Sonnet 5 level offers roughly similar intelligence?
4. Hard workloads under-think at `medium`. What should change first?
5. Claude Sonnet 5 over-explains in one product. Is "do not over-explain" the best fix?

**Answers**

1. `high` applies, as on Claude Sonnet 4.6. The other levels are `low`, `medium`, `xhigh` and `max`. The effort parameter exchanges capability for faster speed and lower cost, and experimenting with levels tunes tokens against intelligence.
2. The risk is under-thinking, since `low` is reserved for short, scoped tasks and latency-sensitive workloads that are not intelligence-sensitive. Targeted guidance helps:

```text
This task involves multistep reasoning. Think carefully through the problem before responding.
```

3. `medium`. It suits cost-sensitive cases that accept some loss of intelligence to reduce token usage, and the cross-model comparison is only a rough one.
4. The effort level. Raising it is the first lever, and prompting directly for more thinking is for cases that need finer control.
5. Probably not. Added instructions can curb a specific kind of verbosity, but positive examples that display the right level of concision tend to work better than negative examples or instructions about what not to do.